**My server and ngrok tunnel are both up for the Zoom plugin's Hello World Zoom App. I figured I'd test it by opening the ngrok URL in a regular browser tab. Is that how the local test works?**

No, the local test happens inside the Zoom client. The quick start from the Zoom plugin (anthropics/knowledge-work-plugins repository) says to open the app by clicking its name in the Zoom client sidebar. This is the last Marketplace configuration step, after credentials, the Feature tab and the `zoomapp:inmeeting` scope. Outside Zoom, the example's page is written to fall back to an error message with an install link, such as "Not running inside Zoom client."